Grace has finished the lookup half of a question-answering tool for her library's volunteers: she has a `prompt` string containing the question and the matching policy passages. What remains is sending it to Claude and getting plain text back. In the Claude Cookbook's retrieval augmented generation guide (published July 2, 2024), the function `answer_query_base` does this with one Messages API call through the Anthropic Python SDK:

```python
def get_text(response):
    return "".join(block.text for block in response.content if block.type == "text")

response = client.messages.create(
    model="claude-haiku-5-5",
    max_tokens=2500,
    messages=[{"role": "user", "content": prompt}],
)
answer = get_text(response)
```

`client` is an `anthropic.Anthropic` instance. The model is `claude-haiku-5-5`, `max_tokens` is 2500, and the whole prompt travels as a single user message. The function returns the response's text blocks joined together, because current Claude models may return a leading thinking block.